`chat_message:read` is the Zoom classic OAuth scope described as "View current user's team chat messages". A scope is a permission for an app, with a set of associated APIs, and this one has eight: Get a message, Get a forwarded message, Retrieve a thread, List user's chat messages, List a user's chat sessions, List reminders, List bookmarks and List scheduled messages. The list is given in `classic-scopes.md`, a reference file in the oauth skill of the Zoom plugin in anthropics/knowledge-work-plugins.